RailCore is a plugin in the Claude marketplace, made by a developer of the same name. It gives live answers about Indian Railways inside Claude. Its listing names seven kinds of information: train running status, station boards, trains between stations, seats, fares, coach position and PNR status. The plugin also offers saved trips and alerts.